Each failing Claude security control should open a ticket in the right team's queue at an energy utility: identity issues go to one group and desktop management to another. The router uses a fixed lookup table and crashes on anything it doesn't recognize.

The field to route on is `section`, the group to which a control belongs in the Compliance API's Security posture results. It is one of 10 values: `identity_access`, `data_privacy`, `capabilities`, `connectors_integrations`, `chats_desktop_mdm`, `cowork_admin_console`, `cowork_desktop_mdm`, `claude_code_admin_console`, `claude_code_managed_settings` and `healthy_adoption`.

That list is open, because more values can be added. Code should treat an unknown value as a section of its own, neither rejecting it nor folding it into an existing one. In Python, grouping by the raw value does this:

```python
groups = {}
for control in response["controls"]:
    groups.setdefault(control["section"], []).append(control)
```